A front-end developer deploys the browser version of her company's video interview tool. She opens the page and finds an error mentioning SharedArrayBuffer, a name she never typed in her own code.

The tool is built on the Zoom Video SDK. The Zoom plugin for Claude, which is partner-built and kept in the anthropics/knowledge-work-plugins repository, files this error under web-specific issues in its Video SDK troubleshooting reference. The possible cause listed for a SharedArrayBuffer error is missing headers, and the solution is to add COOP/COEP headers. Her next step is to check whether her site sends the COOP and COEP headers, add them if they are absent, and load the page again. If the error remains, the same reference describes a support route that begins with collecting SDK logs.